Git source control gives an enterprise three capabilities for its Agent Skills. The first is history tracking, a record of the changes made to each Skill directory, which is the folder containing `SKILL.md` and any bundled files. The second is code review through pull requests. The third is rollback capability, meaning that the files can be returned to an earlier state. These three benefits are the reasons for storing Skill directories in Git.